**Getting a Claude Desktop policy to apply in WSL**

A Claude Desktop Code session in WSL (Windows Subsystem for Linux) can report that a limit from the organization's policy is missing because Claude Code's managed settings have replaced the policy. The remedy is a change in the Claude Code managed settings used by that distribution, telling Claude Code to merge. Merging never covers output from a `policyHelper`. The change is to set `parentSettingsBehavior` to `"merge"`:

```json
{
  "parentSettingsBehavior": "merge"
}
```